**Does `/fast` in Claude Code save anything to disk?**

It does on most setups. Running `/fast` to switch on fast mode (more speed at a higher cost per token) writes `fastMode: true` into your user settings file, `~/.claude/settings.json`. When you run `/fast` a second time to switch it off, Claude Code deletes the key from that file.

Two platforms behave differently: Google Cloud's Agent Platform and Claude Models on Google Cloud (Anthropic managed). There, `/fast` leaves the `fastMode` key unwritten, and if a `true` is already saved in your settings, Claude Code disregards it.